**Where do I download the Claude logo image for the button?**

*Looking for a PNG or a hosted URL, plus the right orange.*

You don't need an image file. In both button samples for Claude Platform OAuth (beta), sign-in and Linked billing, the Claude logo is an inline SVG that comes before the words. With the path data shortened to `...`, it reads:

```html
<svg xmlns="http://www.w3.org/2000/svg" viewBox="0 0 24 24" width="20" height="20" aria-hidden="true">
  <path fill="#D97757" d="..."/>
</svg>
```

The color you want is `#D97757`, the path's fill. The SVG has a `viewBox` of `0 0 24 24`, `width` and `height` of `20`, and `aria-hidden="true"`. Because the anchor holds the logo, the button needs no Anthropic host in your Content Security Policy.